**When I ask Claude Cowork for a variance write-up, where does the draft end up? Can it go into the commentary document I've already started?**

It can, and your prompt decides. If you name a specific file as the output, Claude Cowork edits that file, so naming your existing commentary document puts the work there. If you don't name a file, Cowork creates the draft in your working folder, the folder on your machine that you pointed it at, for you to audit. A prompt that ends with "Write it to the close folder" names no particular file, so it produces a new draft in that folder.